**What stops the model in a Claude orchestration mode harness from calling the fan-out tool again and again until my quota is gone?**

In production, budget enforcement does, and you typically add it yourself. The Python example's fan-out limits are narrower: `MAX_TOTAL_SUBTASKS` caps how many subtasks the model may queue in a single call to Workflow (the tool that launches parallel subagents), and `MAX_CONCURRENT` caps how many run at the same time. Neither one counts across calls.

A harness for real workloads tracks the total number of subagents launched over the whole session and refuses to go past a hard cap, so a runaway plan cannot exhaust your quota. This matters because fan-out multiplies token usage: one request can spawn many subagent conversations.